**Letting Claude click, type, scroll and take screenshots**

Some tasks call for moving a mouse, clicking, typing text, pressing key combinations, capturing the screen or scrolling through an interface. Claude can ask for any of these, along with other interface interactions, through tool use requests that the developer's server then carries out. The feature that makes these requests available is computer use, which a developer enables by sending Claude a special tool schema.